**Q: I've installed the Binder Gauntlet skill in Claude Code and would like to try it before using my own protein. Is there a sample target, and how do I set up the folder?**

The Binder Gauntlet quickstart uses a public sample target, which a script in Anthropic's `anthropics/life-sciences` repository fetches for you. Run these lines in a terminal:

```bash
git clone https://github.com/anthropics/life-sciences ~/life-sciences
mkdir ~/binder-run && cd ~/binder-run
sh ~/life-sciences/binder-gauntlet/sample/fetch-sample.sh
cp ~/life-sciences/binder-gauntlet/TOOLS.md.example TOOLS.md
```

The first line clones the repository to `~/life-sciences`. Next comes the working folder, `~/binder-run`, where `fetch-sample.sh` is run to get the target. The last line copies the template `TOOLS.md.example` into that folder as `TOOLS.md`, which you then fill in to tell Claude how to call each tool on your machine.